Customers of a bike repair shop began getting the same "your bike is ready" text two or three times. The shop's Claude Managed Agents client had always waited for the session to go idle and then run every call that the idle event listed. The duplicates began when the developer created sessions with async tools, which let the agent keep working while its tool calls run (Managed Agents is in beta, header `managed-agents-2026-04-01`).

With async tools, several `session.status_idle` events can list the same call, so that loop repeats work. The fix is to act on each call's own event, such as `agent.custom_tool_use`, as it arrives on the event stream. The client records the call's ID before starting it and runs each call only once. When a later idle event lists an ID that was already started, the client ignores it.